Conference organizers want one long proceedings digest from Claude, stored as a single record. It took two requests to produce, and the developer is unsure which pieces of each response belong in that record.

Resumable Messages, the Claude API beta (header `resumption-2026-10-08`) that continues a paused turn with a resumption token, has a clear answer. Say response 1 completes a `thinking` block and then hits `max_tokens` inside the text. Its partial text appears in `incomplete_content` and is not sent back. After the application resends the request with the thinking block and the token, response 2 delivers the text block whole: the output from before the pause plus the new output.

The stored assistant turn is therefore the thinking block from response 1 and the text block from response 2. Prepending the earlier partial text would duplicate the opening of the digest.